`onUserShareStatusChanged` is the Zoom Video SDK callback that drives subscriptions in the Zoom plugin's raw-data screen-share example. It reads the status with `pShareAction->getShareStatus()`. On `ZoomVideoSDKShareStatus_Start` or `ZoomVideoSDKShareStatus_Resume` it subscribes to the share's raw data pipe, and on `ZoomVideoSDKShareStatus_Stop` it unsubscribes.

```cpp
ZoomVideoSDKShareStatus status = pShareAction->getShareStatus();

if (status == ZoomVideoSDKShareStatus_Start || 
    status == ZoomVideoSDKShareStatus_Resume) 
{
    SubscribeToShareRawData(pShareAction);
}
else if (status == ZoomVideoSDKShareStatus_Stop) 
{
    UnsubscribeFromShareRawData(pShareAction);
}
```